Whether Claude thinks between tool calls without a beta depends on the thinking type. Under a fixed `budget_tokens` budget, on Claude Haiku 4.5 for example, it never does, and the request has to include a beta. On models that reject fixed budgets by returning a 400 error for type `"enabled"`, adaptive thinking already interleaves and the beta changes nothing. The fixed-budget mode is extended thinking, deprecated on Claude Platform, and the beta it depends on is `interleaved-thinking-2025-05-14`.